**Can a Claude Text to SQL pipeline filter on a computed ratio?**

*New to this. Simple lookups seem easy, but what about something like "only departments where the top salary is more than three times the lowest"?*

The Claude Cookbook guide "Text to SQL with Claude" (September 23, 2024) tested that request with its self-improving pipeline, a Python loop that runs the generated SQL and retries after errors. In the run shown in the guide, no retry was needed: the first attempt executed against the SQLite test database. (The notebook sets `MODEL_NAME = "claude-sonnet-5-5"`.) The query joined `departments` with `employees`, grouped per department, and filtered the groups with `HAVING`:

```sql
SELECT
    d.name,
    MAX(e.salary) / MIN(e.salary) as salary_ratio
FROM
    departments d
    JOIN employees e ON d.id = e.department_id
GROUP BY
    d.id, d.name
HAVING
    MAX(e.salary) / MIN(e.salary) > 3;
```

Ten departments came back, with ratios ranging from 3.106824 for Engineering to 4.888909 for Legal.